The research-connector pre-flight is a check that the `termination-review` skill in Anthropic's employment-legal plugin requires before the memo is emitted. Claude checks whether a legal research connector is reachable for the session: Westlaw, CourtListener or any firm-configured research MCP. If no connector returned results during the Step 3 jurisdiction research, or none is configured at run time, Claude records that in the **Sources:** line of the reviewer note. The skill says not to emit a standalone banner above the memo, and per-citation `[model knowledge — verify]` tags remain inline.